**Q: I'm writing a handler for the memory tool in the Claude Platform's beta Messages API. For the `create` command I assumed the file body arrives in a field called `content`. Is that it?**

No, the field is named `file_text`. The `create` command is typed as `BetaMemoryTool20250818CreateCommand`, and besides `command: "create"` it has two string fields. `path` is where the file should be created, and `file_text` is the content to write to the file. Neither is marked optional. For example:

```json
{
  "command": "create",
  "path": "notes.txt",
  "file_text": "Draft outline for chapter one."
}
```

A handler for this command should read the destination from `path` and the body from `file_text`.